A bootcamp instructor is preparing a lesson and wants one simple description of what happens after a student types a request to a coding agent.

Delba de Oliveira's July 22, 2026 article "Building verification loops in Claude Code with skills" supplies it. According to the article, most agentic coding sessions follow a loop. The user asks for a change. Claude gathers context, takes action and verifies the results. If needed, it loops back to gather additional context. The article calls this the agentic loop and numbers its stages: 1. gathering context, 2. taking action, 3. verifying results.

The instructor can write those three stages on the board with the student's request in front of them, and explain that the third stage, verification, is how agents check their work before responding. The return to gathering context happens only if it is needed.